A chess coach has built a hobby Zoom App that shows a board during lessons. He has no server and doesn't want to rent one just so his students' copies of the app stay in step with his.

The Zoom plugin for Claude, in Anthropic's knowledge-work-plugins repository, covers this case in its guide to Collaborate mode, the Zoom Apps feature for real-time shared state. Its SDK message passing pattern needs no server, because state travels by direct peer messaging. All participants call `connect()`, and an `onConnect` listener signals the connection to other instances of the app:

```javascript
await zoomSdk.connect();

zoomSdk.addEventListener('onConnect', () => {
  console.log('Connected to other instances');
});
```

State is then sent to all connected instances with `zoomSdk.postMessage()`, and each instance receives it through an `onMessage` listener. The coach's app can broadcast the board position this way after each move.